**A new Cowork thread started without your request**

Seeing a thread begin, or an existing one receive a message, right after another thread delivered its report is expected in a Cowork project. Claude checks with you beforehand only if the organization has switched off Auto mode. Approvals for steps inside a thread still follow that thread's permission mode. This self-directed continuation comes from Claude in the project's chat, when the project coordinator is on in an organization that runs Claude Desktop with its own model provider.